**Pre-merge checklist for a crate that calls Claude from Rust**

Work through these items before merging code that uses the Anthropic Rust SDK, which is in beta, to call the Claude API.

1. **Compiler version.** Confirm that local and CI toolchains are at 1.94.1 or above, the minimum the SDK supports. Anthropic's samples target the latest stable Rust release.

2. **Both dependencies.** The project needs the SDK plus the Tokio runtime with two features enabled:

   ```bash
   cargo add anthropic
   cargo add tokio --features macros,rt-multi-thread
   ```

3. **A clean build.** Each request parameter has its own method on `MessageCreateParams::builder()`. A missing required parameter is a compile error, so a successful build shows that none was left out.

4. **Workspace header.** Find out what kind of API key the deployment uses. For a personal or service account key scoped to the organization, requests name the workspace through the `anthropic-workspace-id` header, whose value is the workspace ID. The SDK has an option to set this per request.

5. **Token endpoint redirects.** This item applies only if the client's `credentials()` function fetches tokens with the `oauth2` crate, calling `oauth.exchange_client_credentials()` and then `request_async(&http)`. Look at how `http` was built:

   ```rust
   let http = reqwest::Client::builder()
       .redirect(redirect::Policy::none())
       .build()?;
   ```

   The `redirect::Policy::none()` setting keeps the client secret from being passed along to another address. Here `reqwest` and `redirect` are imported through `oauth2::reqwest`.